**`thinking`**

`thinking` is the optional Claude API parameter that configures Claude's thinking, including in beta Message Batch `params`. Under `{"type": "adaptive"}`, Claude decides when and how much to think. Under `{"type": "enabled"}`, called manual extended thinking, you set `budget_tokens` to at least 1,024:

```json
{"thinking": {"type": "enabled", "budget_tokens": 1024}}
```

Thinking tokens count toward `max_tokens`. The accepted `type` values, and the behavior when `thinking` is omitted, depend on the model.